Two developers at a meal-kit company share a repository that describes their recipe-planning agent. The first ran `ant apply` on her laptop and pushed the resource files. When the second cloned the repository and ran the same command, the printed plan proposed creating a new agent and memory store rather than updating the existing ones.

A file was left out of the commit. `ant apply`, added in `ant` CLI version 1.30.0 on September 3, 2026, creates and updates agents, environments, skills, memory stores, and deployments from repository files. It writes a lockfile named `claude-lock.json` when run.

Committing that lockfile ensures that later runs, on a developer's machine or in CI, update the same resources rather than creating new ones. The second developer declines the plan, the first commits her `claude-lock.json`, and he pulls it before running `ant apply` again.